**My `tool_results` list came out empty**

*Claude fetched a URL with `web_fetch` and called none of my tools, so my handler built zero results. Do I send an empty results message, or an acknowledgement?*

Neither. A Claude API turn made up only of server tool calls, which Anthropic executes, requires no client `tool_result` blocks. The result blocks are normally in the response already: each `server_tool_use` block has a partner, such as `web_fetch_tool_result`, with a matching `tool_use_id`.

The exception is a turn that comes back suspended, for example with `stop_reason` set to `pause_turn`. You still write no results for it. Re-send the response as-is with the same tools, and check `stop_reason` again, since a continued turn can pause more than once. With Resumable Messages (beta) enabled, continue using the resumption token.